**Choosing a release by what the fleet does**

Which release goes into your image depends on how a Claude Code self-hosted environment (public beta for Team and Enterprise plans) will be used. A fleet with a self-hosted Agent Proxy needs an image built on Claude Code v2.1.352 or newer, and running the egress check script calls for one more package, `iputils-ping`. Handling Claude Tag sessions takes at least v2.1.229. With neither in play, the baseline for the self-hosted runner is v2.1.224 or later.